Email addresses are not resolved when you read a local session's transcript with the Compliance API's Retrieve local session messages endpoint. The response identifies the session behind the messages through an object of type `compliance_local_session` (the example `id` starts with `clls_`), but the user's address inside it is null on every call. That object is the top-level `session` field, and the always-null value is `session.user.email_address`.